Priya handles advertising for an online shoe shop ahead of a seasonal sale. She needs to shift budgets, adjust what the shop bids, and update ad text, and her account mixes text ads, product ads and a broader automated campaign type. She asks whether a single Claude plugin reaches all of them.

The listing for Adspirer Search Ads, a Claude plugin made by Adspirer, says that it manages three things: bids, budgets and responsive search ad copy. It names three campaign types across which it does so, namely Search, Shopping and Performance Max. By that description, Priya's budget changes, bid changes and copy updates all fall within the plugin's stated range. The plugin performs this work through Adspirer's hosted Search Ads MCP server, which is how it runs Google Ads and Microsoft Advertising campaigns from Claude.